Anthropic's Claude Science adoption roadmap says governance should be settled before scale, not after. It lists four decisions: who owns each skill in the catalog, how a skill is QC'd (quality-checked) before it is shared beyond its author's group, how provenance bundles are retained for analyses that feed regulatory or publication outputs, and how the network allowlist is reviewed when a group requests a new external database.